A `progressToken` is the value that an MCP client places in a request's `_meta` field so that the server can report progress against it. The `apps-sdk-messages.md` reference of the `build-mcp-app` skill, part of the `mcp-server-dev` plugin in Anthropic's `anthropics/claude-plugins-official` repository, advises MCP servers to emit progress notifications for long-running operations. The client supplies the token, and each notification the server emits carries it. A tool handler reads it from its second argument, `extra`:

```typescript
const token = extra._meta?.progressToken;
```